**Incident review: fixing one upstream cut off the other two**

*Setting.* A hypothetical team runs an MCP tunnel on Claude Platform (research preview). Its proxy forwards requests to upstream MCP servers. Two of them live at `10.x` and `192.168.x` addresses and worked with no allowlist configured.

*Trigger.* The team added a third server at `203.0.113.7`. The proxy logged:

```
IP validation failed: 203.0.113.7 is not a private address
```

This message means the upstream hostname resolved to an address outside the RFC1918 private ranges that the proxy permits by default. The address was the team's own server, so the prescribed remedy applied: add the narrowest CIDR that covers it to `upstream.allowed_ips`.

*Mistake.* The engineer wrote a list holding only `203.0.113.7/32`. The new server became reachable and the two older ones did not stay so. Once `allowed_ips` is set, it replaces the RFC1918 default and is not merged with it, so the private ranges were no longer allowed.

*Correction.* The setting is a YAML list of CIDRs in `config/mcp-proxy.yaml`, nested under `upstream:` and then `allowed_ips:`. The repaired version names the ranges that the older servers use:

```yaml
upstream:
  allowed_ips:
    - 10.0.0.0/8
    - 192.168.0.0/16
    - 203.0.113.7/32
```

`172.16.0.0/12` would join the list if an upstream used it. Loopback, `127.0.0.0/8`, stays out because it is meant for local testing only.

*Rejected idea.* Someone proposed addressing the new server over IPv6. The connection from proxy to upstream supports only IPv4, and the egress range that cloudflared uses to reach the tunnel edge is a separate hop with no bearing on that limit.